A crowdsourced birdwatching app uses Claude to name species from written sightings. Each test case is graded for correctness, and the developer also counts how many different species each prompt version named across the whole run, a figure that no single case has. She writes both numbers beside the version, yet only one has any effect.

That is how the hillclimb report treats `Variant.metrics` in a hillclimb/v2 `state.json`. The map, shaped `{ [metric_id]: number }`, exists only for summary-only metrics. Any metric that appears in `examples[].results` is ignored in the map, because the UI derives that number from the rows.

```json
{ "id": "v2", "metrics": { "distinct_species": 41 } }
```

The run-wide count belongs there. The correctness figure should be dropped from the map, as the per-case rows already determine it.